An instructional coach has a set of math misconception notes written by a retired colleague and thinks they belong in Anthropic's k12-teacher-skills repository. The notes are not hers, so she cannot present them as her own work.

Section 7, "Third-Party Work," of the project's Individual Contributor License Agreement v2.2 gives her a route. She may submit work she did not create to Anthropic, PBC, but separately from any Contribution of her own. With it she identifies the complete details of where it came from and of any license or other restriction she is personally aware of, which includes, among others, related patents, trademarks and license agreements. She also marks the work conspicuously with this wording, putting the colleague's name in the brackets:

```
Submitted on behalf of a third-party: [named here]
```